To see which files are stored in the Claude Files API, a TypeScript program walks through them one at a time with an asynchronous `for await` loop. This helps when the program needs an inventory of file names and IDs. The thing being iterated is `client.files.list()`, available without a beta header from version 0.119.0 of Anthropic's TypeScript SDK.

```typescript
import Anthropic from "@anthropic-ai/sdk";

const client = new Anthropic();

for await (const f of client.files.list()) {
  console.log(`${f.id}: ${f.filename} (${f.size_bytes} bytes)`);
}
```